Agendas for multi-day conferences overflow the output limit of an event-planning app, and the developer's fix so far is a "try again" button.

A TypeScript tool runner (beta, Claude SDK) can resend the turn by itself. A cut-off response has `stop_reason === "max_tokens"`:

```typescript
const MAX_TOKEN_CEILING = 8192;

for await (const message of runner) {
  if (message.stop_reason === "max_tokens") {
    const current = runner.params.max_tokens;
    if (current >= MAX_TOKEN_CEILING) {
      break;
    }
    const doubled = Math.min(current * 2, MAX_TOKEN_CEILING);
    runner.setMessagesParams((params) => ({ ...params, max_tokens: doubled }));
  }
}
```

`setMessagesParams()` marks state as modified, so the truncated message is never appended and the same turn goes out again with double the budget. The `break` stops retries once the budget reaches your ceiling, 8192 here. On every other turn the code touches nothing, so the runner keeps appending messages and tool results automatically.